Issuing a legal hold, refreshing it, releasing it and reporting on it are all handled by one command in Anthropic's Litigation Counsel Plugin, `litigation-legal`. The four actions correspond to the flags `--issue`, `--refresh`, `--release` and `--status`. Its outputs are a `.docx` file and an update to the log of matters. The full form of the command is `/litigation-legal:legal-hold [slug] [--issue/--refresh/--release/--status]`.